**Q: We found a repository that publishes a whole set of plugins. Do I have to split it up and upload each one separately in Claude for Government? What does the upload even accept?**

You don't need to split it. The **Plugins** card in Claude for Government, under **Settings > Config** in the admin portal, accepts a single `.zip` or `.skill` file. That file can be one of three things: one skill, one plugin package, or a marketplace archive, which is an archive holding several plugins. The downloaded ZIP of a repository that publishes a set of plugins is an example of a marketplace archive. After you drop it, you select which plugins to add, and only plugins whose files are packaged inside the archive are added.